**Ruby SDK: does `.data` on the organization users list hold everyone?**

No, `.data` holds one page. The Ruby SDK lists members of your Anthropic organization through the Admin API, Claude Platform's organization-management API, with `client.beta.organization.users.list(limit: 10)`. To go through the full membership, call `.auto_paging_each`, which fetches subsequent pages for you:

```ruby
client.beta.organization.users.list(limit: 10).auto_paging_each do |user|
  puts user
end
```

Reading `client.beta.organization.users.list(limit: 10).data` suits a case where one page is all you want, such as a quick check that the call works. A complete roster needs `.auto_paging_each`, because any member beyond the first page is absent from `.data`. The `client.beta.organization` accessor appears in SDK releases from August 26, 2026 on.